An operations script for a self-hosted Claude Managed Agents environment may need to look at the work queue and then stop one work item. The script should live away from the worker host, since it authenticates with `x-api-key` and that organization-scoped key must stay out of reach of the agent's tool calls. The look at the queue takes an environment ID, while the stop takes a work ID plus the environment ID and gives back `work.state`. The beta SDK methods are `stats` and `stop` under `client.beta.environments.work`, shown here in Python:

```python
import anthropic

client = anthropic.Anthropic()
print(client.beta.environments.work.stats(environment_id))
client.beta.environments.work.stop(work_id, environment_id=environment_id)
```